Which platform you run on decides how much storage you have to supply for Anthropic's Enterprise Frontier Safeguards beta. Only Claude Platform lets you go without a bucket for Safety Cases and Transcripts (prompt and response copies that your team can read). Claude Models on Google Cloud (Anthropic managed) and Claude Platform on AWS both require one. No platform waives the bucket for Sealed Safety Data, the encrypted prompts, responses, and model reasoning. A bucket that you provide in your own cloud account this way is called customer-owned storage.